A novelist lets Claude keep notes on plot twists and characters between sessions, and out of curiosity he asks whether those stored notes sit on his disk as readable text or in scrambled form. He would also like to know whether he has to switch anything on.

If he uses Perseus Vault, the memory plugin listed on the Claude marketplace, the stored data has encryption at rest, meaning it is encrypted while saved in storage. The cipher is AES-256-GCM. That encryption is enabled by default for fresh installations, so a first-time install on his machine starts with it turned on and requires no extra step from him. The default is stated for fresh installations specifically, so someone working from an existing installation of Perseus Vault should not assume it covers their case.